**"Can work" and "did work this round"**

Knowing that an agent is able to call a tool says nothing about whether it called the tool during round 3 of an eval. A hill-climb on a Claude-powered app therefore gathers two kinds of evidence. One is collected before the loop and shows that the mechanism is capable of working. The other is measured in every round and shows that the mechanism really fired. In `/claude-api hillclimb`, the first is the wiring probe and the second is the engagement rate.